**Can a spending cap be put on a Managed Agents session that already exists?**

A session in the Claude Managed Agents beta that was created without a spending cap cannot be given one later. Updating a session allows only two operations on the cap: adjusting an existing one or taking it away. Any session that needs a limit must therefore receive it at creation, through the `budget` field of CreateSession, whose `amount` is written in cents (`"500"` means $5).